**Q: I want to build a gallery of video tiles in a Zoom Meeting SDK app on Windows, but where do the user IDs for each person come from?**

They come from the participants controller. Call `GetMeetingParticipantsController()` on the meeting service, then `GetParticipantsList()` on the controller. The result is an `IList<unsigned int>*`, whose length you read with `GetCount()` and whose entries you read with `GetItem(i)`. In the Custom UI example from the Zoom plugin in Anthropic's knowledge-work-plugins repository, a loop walks this list to build gallery elements, stopping at a `MAX_GALLERY` cap:

```cpp
IMeetingParticipantsController* pParticipants =
    pMeetingService->GetMeetingParticipantsController();
IList<unsigned int>* pUserList = pParticipants->GetParticipantsList();

for (int i = 0; i < pUserList->GetCount() && i < MAX_GALLERY; i++) {
    unsigned int userId = pUserList->GetItem(i);
}
```

Inside that loop, the example creates one normal video element per user and calls `Subscribe(userId)` on it.